# Reading prompts during the single-agent-loop-kit audit

Anthropic's single-agent-loop-kit repository is a starter kit for moving a multi-agent system, meaning a router or orchestrator in front of specialist subagents, toward one agent loop that loads skills and tools on demand. The repository is a reference implementation and is not maintained. Its skill begins with Step 0, the audit, during which nothing in the code changes.

One part of the audit looks ahead to folding, the later step that turns a subagent into a skill, tools, or both inside the main agent. The skill instructs Claude to read the prompt of every agent, and the router's prompt is no exception. Whatever the fold step will need is written down in the "Prompt notes" section of the plan.

Four kinds of content are to be noted in each prompt.

First come rules that are really hard limits. The kit says such a rule belongs in a tool, since a tool is the place where it can be enforced.

Second are persona and tone instructions. These are flagged because the main prompt owns voice once the system runs as a single loop. The kit's position is that one agent should have one voice.

Third are instructions that refer to other agents. The kit's example is "ask the router to call X first".

Fourth are the rules that different teams have added to the router prompt, together with any of them that contradict each other. The kit observes that the router's prompt is usually the longest in the system and holds the rules every team added.